`steering-examples.json` is the file in which the `market-researcher` managed-agent template, part of Anthropic's anthropics/financial-services repository, ships its example steering events. The repository lists this agent's steering event in the form `Primer: <sector or theme>, angle: <text>`. The template's README suggests two ways to start runs: kick one off from a research-queue event, or fan runs out across a coverage map.